**Which ethical concerns does AI Fluency for K-12 Educators ask teachers to think about, and must I address all of them?**

The ethics lesson of this Claude Academy course lists six tensions: dependency, de-socialization, bias, student agency, equity of access and environmental impact. You are not expected to work through the full list. Thinking about your role and the students you serve, you select one or two that feel most important or most unresolved for you right now. A concern of your own that isn't among the six is also allowed. You then jot a quick note on why it matters in your context, and the next part of the exercise turns your choice into written commitments.